A product manager named Inés is scoping the history panel for a desktop writing assistant that runs on the Python Claude Agent SDK. Her wish list is long: scroll through old chats, reopen one, give it a better name, label it by client, and branch off from the middle. She wants to know how much of that her engineers must invent.

The SDK's session management functions, which arrived in `claude-agent-sdk` v0.1.51, cover the whole list. They list a project's past sessions (stored conversations) with pagination and metadata such as branch, title and last-modified time. They read a stored session's messages. They rename, tag and filter sessions so that users can organize their history, and they fork a session at any point.

Paging, for example, uses `limit` and `offset`:

```python
from claude_agent_sdk import list_sessions

page_2 = list_sessions(directory="/path/to/project", limit=20, offset=20)
```